**edit-talking-head-video (Descript plugin for Claude)**

`edit-talking-head-video` belongs to the Descript plugin for Claude. It turns a raw talking-head recording, like a vlog, tutorial, or course lesson, into a finished video. The Claude marketplace listing says that it removes retakes and filler words, tightens the pacing, and adds layouts, lower-thirds (graphics in the lower part of the frame), and b-roll (supplementary footage).